# Bug write-up: the tool loop with no exit

This is an illustrative report about a hand-written Claude API tool loop for a client tool, meaning a tool that the application runs itself.

**What happened.** During development, Claude called `get_weather` without a required parameter. The application answered with a `tool_result` block that had `is_error: true` and the text `"failed"`. A new `tool_use` block for the same tool came back, also invalid, and the loop had no condition that would stop the exchange.

**Contributing factors**

1. *No retry ceiling.* After an `is_error: true` result, Claude might call the same tool again with a fresh `tool_use` block. The loop is responsible for limiting how many retries it allows.
2. *An empty error message.* The word `"failed"` told Claude neither what went wrong nor what to try. A message in the style of `"Rate limit exceeded. Retry after 60 seconds."` carries both, so Claude can recover or adapt without guessing.
3. *A thin tool definition.* An invalid call usually means that Claude did not have enough information to use the tool correctly. The tool's `description` was a few words long.

**Fixes**

- The team expanded the `description` values in the tool definition and sent the request again. During development this is the best response to an invalid call. Continuing the conversation with an `is_error` result remains a valid option.
- They added `strict: true` to the tool definition. This turns on strict tool use, which makes Claude's tool inputs follow the tool's schema.
- They added a retry counter to the loop, with a fixed maximum.
- They rewrote each error string to name the problem and a next step.